**How to write valid frontmatter for an Agent Skill's `SKILL.md`**

Every Agent Skill for Claude has a `SKILL.md` file with YAML frontmatter, the metadata that identifies the Skill. Two fields are required, `name` and `description`, and each is checked against its own validation rules.

1. **Choose the `name`.** Keep it to 64 characters at most. Use only lowercase letters, numbers and hyphens. Leave out XML tags and reserved words. A value like `pdf-form-filler` uses permitted characters; `PDF_Form Filler` breaks the rule three ways, with capitals, an underscore and a space.

2. **Write the `description`.** It cannot be empty, it can run to 1,024 characters, and it may not contain XML tags.

3. **Make the description do two jobs.** Say what the Skill does, then say when to use it. Be specific and include the key terms of the task.

4. **Check the result.** Count the characters in both fields and scan each for XML tags.

A frontmatter block that follows these steps:

```yaml
---
name: pdf-form-filler
description: Fills PDF form fields from a spreadsheet and validates the values before applying them. Use when the user asks to complete or update a PDF form.
---
```

The first sentence of that description covers function, and the second covers the occasion for use. "PDF", "form fields" and "spreadsheet" serve as key terms. The effort is worthwhile because at startup only the name and description of each Skill are pre-loaded into the system prompt, and Claude reads the rest of `SKILL.md` only once the Skill becomes relevant.